The address claude.ai/science leads to scientific research tools inside Claude, such as running analysis code and searching scientific databases. That address belongs to Claude Science, a beta feature whose access is moving out of a standalone desktop app and into Claude. Anyone who worked in the earlier desktop app can bring that work across with help from the Claude Science migration FAQs.